**I have tools installed on my Apple silicon Mac that Claude Science can't seem to reach. Is there a way, and what do I give up?**

By default, Claude Science runs code on a Mac in a virtual machine that is separate from your other software. On an Apple silicon Mac, the **Run directly on this Mac** setting runs code on the Mac itself, in a sandbox, where it can use your installed software.

There are two trade-offs. Your files are less protected than in the virtual machine, and code can read the folders you add but can't change them.

The setting needs Claude desktop app version 19.9903 or later. On Team and Enterprise plans, it needs version 19.28495 or later, and an Owner must allow it.